**Deletion protection: default state and effect on destroy**

Deletion protection exists on some, not all, resources of the Anthropic Terraform provider, and those resources start with it turned on. As long as it stays on, it overrides the resource's usual destroy behavior. Where `terraform destroy` would otherwise archive or delete the resource, the command stops and returns an error. Descriptions of what destroy does to a protected resource apply only once the protection is off.